A voice helper for pest-control technicians sends Claude API requests in fast mode (`speed: "fast"`). After a refusal, its code swaps the model name and resends everything else untouched. Some of those retries come back as 400 errors.

Handing a refused request to a fallback model, the second model that takes it over, can require changing the request. Anthropic's Fallback models reference documents what to change. `speed` is one such field: in your own retry, delete it to run at standard speed, and keep it only where you have fast mode on the fallback model, with any beta it needs.

Cloud platforms add rules. On Claude Models on Google Cloud (Google managed), don't send the `fast-mode-2026-02-01` beta, because a standard-speed request with it returns a 400 error. On Microsoft Foundry, name a deployment of a different model, without `-fast`.